**New to this: my script will list and stream the per-agent threads of a Claude Managed Agents session. What beta value does it need, and does my model choice matter?**

Send the beta header `managed-agents-2026-04-01`. Session threads, the separate thread that each agent in a multiagent session works in, are a beta feature on every model, so picking a different Claude model doesn't take them out of beta or change the header value. There is nothing else to enable, because threads are always on in the Managed Agents API. You get them, in beta, on four platforms: the Claude API, Amazon Bedrock, Claude Platform on AWS, and Claude Models on Google Cloud (Anthropic managed).